**I've heard the audit-xls skill's tax check leaves room for deferred taxes instead of demanding an exact rate match. Is that true, and what else does it test on the income statement?**

That's correct. The audit-xls skill from Anthropic's anthropics/financial-services repository (earnings-reviewer plugin) tests that tax expense equals pre-tax income × tax rate, while allowing for deferred tax adjustments. Tax is one of three income statement checks, all of which run only at model scope, the audit of the whole workbook. A second check confirms that the revenue build ties to segment or product detail. The third confirms that the share count ties to the dilution schedule, which covers options, converts and buybacks.